A business that keeps its books in Xero and one that keeps them in QuickBooks can both use the tax-season-organizer skill in Anthropic's small-business plugin. Claude's instruction is to work with the accounting ledger that happens to be connected, since the skill's Connector Query Guide ranks neither above the other and calls them peers. For that rule the guide refers to the plugin's `shared/connector-neutrality.md` file.